A user name like `DOMAIN\user` may not reach the OpenSSH client when Claude Desktop on macOS or Linux opens an SSH remote session. The final line under **View details** decides the fix. A retry is the step for `couldn't write that file` and for `couldn't find which system ssh_config this ssh reads`. For `needs the Include line in this file to use a full path`, edit the named file so that its `Include` path is complete and begins with `/`. The card's title is "This computer's ssh refuses a backslash or dollar sign in user names".